# Decision guide: what changes the course of an AI impact assessment

Several findings alter what Claude is told to do under the `aia-generation` skill, which belongs to the AI Governance plugin in Anthropic's claude-for-legal repository.

**A human reviewer "rarely" changes the output.** The skill regards this as rubber-stamping and does not count it as real review.

**The system has reached a given deployment stage.**
- If it is proposed, run a design review.
- If it is in pilot, add a "before you scale" gate to the design review.
- If it is live, run a retrospective check for harm and a go-forward review.
- If it is live and scaled, do all of these and add a remediation plan where issues are found, because such a system can't just be turned off.

**The use case falls outside the regulatory footprint.** The `## Regulatory footprint` is the list of regimes recorded at cold-start, the plugin's first-run interview. When the use case brings in a population such as children or EU data subjects, or a decision type such as hiring or creditworthiness, that the footprint does not contemplate, re-derive the regimes from the company's operating jurisdictions and the decision type. Do not iterate over the stale list.

**The profile's `AI role` is `Both`.** The company is then a provider or builder as well as a deployer. Section 6 must include a per-regime table with the columns Obligation, As provider and As deployer. A merged list, in the skill's view, drops obligations and blurs risks, because most regimes treat the roles differently.

**The classification is high-risk or equivalent.** Flag it and cite the provision and regime. State that the assessment records internal review and is no substitute for a formal conformity assessment that the regime requires. Recommend external legal review ahead of deployment in that jurisdiction.